**Q: I run concurrent Ruby code with threads and Fibers. What concurrency work went into the early Anthropic Ruby SDK?**

Version 0.1.0-alpha.1 of the Anthropic Ruby SDK (anthropic-sdk-ruby), released on 2025-04-08, included two features that matter for your setup. First, it made the SDK's enum classes, the classes that represent fixed sets of values, thread safe. Second, it added support for overlapping HTTP requests in the same Fiber, Ruby's lightweight unit of cooperative concurrency. The thread-safety change was about enum classes specifically, and the Fiber change was about overlapping HTTP requests, so read each one at that scope.